A secondary school teacher, Daan, prepares a weekly current-affairs lesson. Some weeks he wants to see what has just been published, and other weeks he needs articles on one chosen theme. Before adding a news source to Claude, he wants to know which functions it brings along.

The NOS connector for Claude, whose listing promises answers based on the best of nos.nl, provides two tools. Its page in the Claude marketplace names them as follows:

```
latest_articles
search_articles
```

Judging by their names, the two tools line up with Daan's two needs: `latest_articles` points to the most recent articles, and `search_articles` points to searching for articles. These two are the only tools shown on the NOS listing, which gives their names without further description. Daan can find the list at claude.com/marketplace/plugins/nos, under the heading "Tools."